Priya leads quality assurance for a travel booking team, and her engineers write browser tests in Playwright. She wants to know when her coding assistant will run a formal, tool-backed evaluation of those tests and when it will not. The `testdino-audit` skill, part of the TestDino plugin in the anthropics/claude-plugins-community GitHub repository, sets that boundary narrowly. Its description says to use it only when the user explicitly asks for a TestDino audit of Playwright automated test code. Both conditions must hold: the request names a TestDino audit, and the target is Playwright test code. When they do, the skill routes the work through the audit tools exposed by the TestDino MCP server, which connects AI agents to TestDino test data. Those tools are `get_audit_report` with `submit_audit_report`, or the legacy `test_audit`. Priya therefore asks in plain terms for a TestDino audit of her Playwright suite.